A high school librarian is putting together a short list of study apps for the school newsletter, and he wants some sign of how users have received each one. For Solvely.ai, an AI learning platform built with Claude, he can point to two figures that Anthropic reported in its customer case study on the company. Solvely ranked as the #1 education app on the App Store, and it held a rating of 4.8 out of 5 stars. Both numbers appear among the case study's key results. Since they describe Solvely's standing when Anthropic published the case study, the librarian should credit them to that case study in the newsletter and not present them as a live ranking.